Sofia administers developer tools at an insurance company where everyone signs in through the corporate login. She asks whose identity a scheduled error-report agent would carry once she approves its access. The agent is the Sentry triage quickstart for Claude Managed Agents in anthropics/claude-quickstarts.

It would carry hers. The quickstart's README explains that on Sentry's hosted MCP server, the `Bearer` authorization scheme always means a token minted by the server's own OAuth flow. Such a token is bound to the user who approved it and inherits that user's standing in the organization: SSO link, 2FA and membership.

This matters for Sofia because organizations with enforced SSO or similar identity policies can reject such tokens on every API call. The Managed Agents vault presents every MCP credential as `Authorization: Bearer <token>`, so a user-bound token is what the agent sends.